For a Claude Code mod to be treated as its organization's code under HIPAA, a `requiredByOrganization` mark by itself is not enough, and neither is a seat granted in a person's own settings. What qualifies is a `prepend` or `append` seat from managed settings, or a delivered copy that proves, as it made the call. The pass is lost if a hook rewrote the call, or if a script or `Monitor` watch placed it on the mod's behalf. The `hipaa-default` mod applies this test to `$.mcp.call`, `$.tool.call`, `$.agent.spawn` and `$.ui.ask`.